Claude Tag, Anthropic's Claude feature in Slack, received a beta update announced in the Claude changelog on August 13, 2026. With this update, Claude Tag reads the whole Slack channel before it decides whether to jump in and reply. The changelog entry lists Slack as the surface and Team and Enterprise as the account types. Its headline reads: "Claude Tag now replies with the channel's context in mind."